**Sticky routing: one workspace, about 1 hour**

Sticky routing, which sends later requests of a conversation directly to the fallback model that answered, has two bounds in server-side fallback (Claude API, beta). Its scope is a single workspace. Its duration is about 1 hour, measured from the latest request it served rather than from the original fallback. Even inside those bounds it is best effort: the requested model can run again at any time, and code has to accept an answer from either model.